`--configure-git` is a startup flag for a Claude Code self-hosted runner, the process that runs cloud sessions inside your own network (self-hosted environments are in public beta on Team and Enterprise plans). The flag, or its environment variable form `SELF_HOSTED_RUNNER_CONFIGURE_GIT=1`, makes the runner write global git config when it starts. That config includes `user.name = Claude` and `user.email = noreply@anthropic.com`, the identity that Anthropic-hosted sessions use. Push credentials are not covered by the flag, so the operator still provides them in the runner image.